Under 100 words is the limit for a reply to a qualified prospect. Within that space the message greets the prospect in the way the owner's voice profile sets out, answers the specific question asked, confirms in one line that the business can help, offers two or three real calendar slots, and signs off per the voice profile. A made-up example offers times like this: "I could walk the sites Thursday morning or Friday after 1. Either work?" This is the standard Qualified reply of the speed-to-lead skill in Anthropic's Small Business plugin.